**What's at the top of the cohort summary from `/semester-handoff`?**

In the legal-clinic plugin of Anthropic's claude-for-legal repository, the skill's cohort summary template starts with four counts: departing students, incoming students, active cases transitioning, and cases closing at semester end with no transition. A Transitions table comes next:

```markdown
| Case | Outgoing | Incoming | Practice area | Urgency |
|---|---|---|---|---|
| [case_id] | [name] | [name or TBD] | [area] | [standard / deadline within 2 weeks / urgent] |
```

Each row is a case passing from an outgoing student to an incoming one. The urgency column takes one of three ratings: standard, deadline within 2 weeks, or urgent.